When a Big Cartel shop has weak traffic, carts or sales, the Claude marketplace on claude.com lists a plugin that takes the shop's URL, audits it, and converts those weak spots into focused conversion tests. It bundles 10 skills, and Poptin setup guidance is offered as an optional extra. The plugin is called BigCartel Sales & CRO Skills - Automations.app.